**SEP-2567's breaking change and server survey**

SEP-2567 (created 2026-03-11) acknowledges that removing sessions from the Model Context Protocol (MCP) breaks anyone relying on them. To size the impact, it cites an automated survey of a random sample of 1000 open source MCP server repos, classified by per-repo LLM analysis. In that survey, 90.0% of repos had no application-level reference to the MCP session ID, and the migration listed for them was none.